After an edit to the attendance policy has been analyzed, the office manager of a design studio asks whether the assistant can now sign it off, email everyone and record who has read it. The handbook-updates skill in Anthropic's employment-legal plugin does none of the three, and it lists them as outside its scope. It does not approve handbook changes, because HR or legal leadership does that. It does not communicate changes to employees. It does not track acknowledgments, although its ready-to-publish checklist includes "Acknowledgment process (if required)" as an item. What the skill provides is the analysis: a diff against the current handbook, cross-reference and state supplement impact tables, and a promise check. The office manager takes that draft to leadership and arranges the announcement and acknowledgments separately.